**Q: Our on-call team is curious about having Claude respond to alerts, but nobody wants a bot merging fixes at 3 a.m. on its own. Is there a pattern that keeps us in charge?**

There is. The Claude Cookbook recipe "Build an SRE incident response agent with Claude Managed Agents" (April 2026) wires Claude into an on-call flow and leaves the merge decision to a person. SRE stands for site reliability engineering.

When an alert fires, the agent reads logs and runbooks, pinpoints the root cause, and opens a pull request with a fix. It then waits for your approval before merging. The recipe is built on Claude Managed Agents, was written by Gagan Bhat, and is also tagged Observability.